**When Claude Code's prompt suggestions are skipped**

Prompt suggestions, the next-prompt proposals that Claude Code offers after Claude responds, don't appear after every turn. Claude Code skips an individual suggestion in several situations, including these:

- The prompt cache is cold, and skipping avoids unnecessary cost.
- The first turn of the conversation just ended (in some sessions).
- The previous response ended in an error.
- You're in plan mode.
- The session belongs to a teammate in an agent team, where skipping is the default. The lead's session still shows suggestions.